"Build an async tool loop" is the Anthropic docs tutorial behind the example Python loop for async tools on the Claude Messages API, the feature that lets an application answer a slow call with `status: "running"` and send the outcome later. Claude waits for that outcome in either of two ways: it calls the `wait` tool, or it ends its turn. The loop is written for both. In particular, an ended turn doesn't terminate it while a call is still running.